A new volunteer coordinator at a museum wants AI help drafting a recruitment email but isn't sure that the museum's rules permit it. His manager is away.

If the museum uses Anthropic's Claude for Nonprofits plugin, he can put the question to Claude directly. Staff can ask "Can I use Claude for this?" and get an answer based on their organization's own AI policy. The answer therefore depends on the museum having written a policy. For organizations that have none yet, Anthropic points to a Claude Academy tutorial called "Claude for Nonprofits: Data handling and your AI use policy." It is aimed at admins, and it walks them through two things: how Claude handles their data, and how to draft and roll out a simple AI use policy.